Each week a community choir's secretary turns rehearsal scribbles into a reminder email, and a member who writes Ruby offered to script the first draft using the choir's AWS account.

The `anthropic` gem covers this with `Anthropic::BedrockMantleClient`, its client for Claude in Amazon Bedrock on the `bedrock-mantle` endpoint. Run `bundle add anthropic` and `bundle add aws-sdk-core`, then create the client with `aws_region`:

```ruby
require "anthropic"

client = Anthropic::BedrockMantleClient.new(aws_region: "us-east-1")

message = client.messages.create(
  model: "anthropic.claude-opus-5-5",
  max_tokens: 1024,
  messages: [{role: "user", content: "Draft a reminder for Thursday's rehearsal."}]
)

text_block = message.content.grep(Anthropic::Models::TextBlock).first
puts text_block.text if text_block
```

The reply arrives as content blocks. `grep(Anthropic::Models::TextBlock)` keeps the text blocks, `.first` takes the earliest, and the trailing `if text_block` skips printing when none was found. Because Claude Opus 5.5 isn't marked Open on Amazon Bedrock, look up its access criteria in the AWS console first.